**If a channel isn't in the Claude Tag API's list, Claude must be off there, right?**

Being unlisted doesn't mean that. A Slack channel is missing from Claude Tag API channel lists when it isn't set up in Claude Tag. Such a channel has no stored settings of its own, so it follows the settings of its workspace. What the workspace says is what you need to check.

To learn what applies there, read the workspace with `include_inherited` set to `true`, which returns the workspace's settings together with inherited values. In an Enterprise Grid, first try looking the channel up under the Grid's ID too. The Claude Tag API is in beta and available to Claude Enterprise organizations only.